A chemistry teaching assistant is about to have an AI model generate a multiple-choice review quiz and assumes it will lift exam results. A colleague suggests checking whether that has worked for others.

It did not work well at first for Jeff Rubin at Syracuse University. In a Q&A with Anthropic, he described building a Claude-based practice exam of 20 multiple-choice questions for his class. When he looked at the data, he said, the results were bad: the practice exam barely moved scores, "Maybe a point above average." He took the problem to experts at Syracuse's School of Education, who told him he wasn't doing it right. Their diagnosis was that multiple choice wasn't testing recall, and that students were clicking through answers without really engaging with the material.